Carlos, a QA lead, gets a recurring roundup from Claude in his project's Slack channel. It keeps listing bug investigations he finished with days ago, and he maintains a side spreadsheet to remember which threads still need him.

Claude Tag, Claude in Slack, suits a lighter convention: mark closed threads. Carlos reacts with ✅ to any thread he considers done. Then he tells his digest routine, the standing work set up in that channel to post the roundup, to skip threads marked that way. For example:

```text
@Claude in the digest, skip any thread that has a ✅ reaction.
```

Both steps are part of the convention: the reaction records his judgment that the work is closed, and the instruction tells the digest to leave it out. This keeps his queue manageable, since every thread needing his judgment routes through him serially.